**Writing a runbook: what's the lifecycle of a worker's environment key?**

*I document operations for our self-hosted Claude Managed Agents server. What should the page on our own workers' key say?*

Cover three points. The key is created by `cma-server-admin bootstrap`, whose output includes these lines:

```text
export ANTHROPIC_ENVIRONMENT_KEY='sk-ant-oat01-...'
# key id: 'etok_...'  expires: '...'
```

It is displayed a single time, so whoever runs the command must store the key, the `etok_...` ID and the expiry in your secret manager right away. And it has a fixed life: after 365 days it stops working. Put a replacement task on the calendar ahead of the printed expiry date, so that your workers have a new key before the old one lapses.